**Porting guide: from a cURL prototype to the Java SDK for Claude Managed Agents**

Suppose you tried Claude Managed Agents (beta) with cURL and now want the environment-creation step in Java. The tempting shortcut is to turn each JSON field into a builder method by guessing its name. Avoid it: Java class, method, namespace and field names should not be extrapolated from cURL request shapes, nor from an SDK for another language. Look up any binding you have not seen in the Java SDK repository or the docs.

**Step 1: the dependency.** The Maven artifact is `com.anthropic:anthropic-java`, shown here at version 3.24.0.

```xml
<dependency>
    <groupId>com.anthropic</groupId>
    <artifactId>anthropic-java</artifactId>
    <version>3.24.0</version>
</dependency>
```

**Step 2: the client and the call.** `AnthropicOkHttpClient` comes from `com.anthropic.client.okhttp`. The three environment types share the package `com.anthropic.models.beta.environments`.

```java
import com.anthropic.client.okhttp.AnthropicOkHttpClient;
import com.anthropic.models.beta.environments.BetaCloudConfigParams;
import com.anthropic.models.beta.environments.BetaLimitedNetworkParams;
import com.anthropic.models.beta.environments.EnvironmentCreateParams;

var client = AnthropicOkHttpClient.fromEnv();

var environment = client.beta().environments().create(EnvironmentCreateParams.builder()
    .name("ported-env")
    .config(BetaCloudConfigParams.builder()
        .networking(BetaLimitedNetworkParams.builder()
            .allowPackageManagers(true)
            .allowMcpServers(true)
            .build())
        .build())
    .build());
```

The request object is `EnvironmentCreateParams`. Its builder receives a name through `.name(...)` and a `BetaCloudConfigParams` object through `.config(...)`. Notice that two of the class names carry a `Beta` prefix and `EnvironmentCreateParams` does not, which is the kind of detail that a JSON body cannot tell you.

**Step 3: read the result.** In place of parsing a response body, call the accessor on the returned object:

```java
System.out.println("Environment ID: " + environment.id());
```

The printed identifier has the form `env_...`.